Marisol runs operations for a regional chain of home goods stores, and her board wants an AI pilot running by next quarter. She is unsure whether the company is ready or where it should begin.

Anthropic's Enterprise AI Transformation Guide for Retail takes up this question in its closing chapter, "Your retail AI roadmap starts today." It advises retailers to conduct an honest organizational readiness assessment before embarking on their first pilots. The reason it gives is that successful transformation begins with an accurate assessment of current capabilities and a clear understanding of the path forward.

For Marisol, the practical step is to fill in the guide's readiness matrix. She scores her organization on eight dimensions, from executive commitment to store technology readiness, and the total points her toward a transformation path before any pilot is chosen.